Omar's report page has an "Export" button that builds a file in JavaScript and links to it with a `blob:` URL. On claude.ai, the button doesn't save the file.

His page is a Claude Code artifact, a live page published from a session, available on Pro, Max, Ultra, Team, and Enterprise plans. The artifact viewer on claude.ai blocks any download the page starts itself, including links to `data:` or `blob:` URLs. Swapping one URL type for the other won't help.

Files have to go through the downloads capability that claude.ai gives artifacts. Omar asks Claude to rebuild the buttons:

```text
Rebuild the download buttons on this page with the downloads capability.
```

Claude declares that capability as part of publishing.